**Findings that ignore how the system is actually deployed**

Nadia runs an internal warehouse dashboard that only staff on the company network can reach, and her team knowingly accepted one risk last year. Nothing in the repository says so, and she expects a scanner to rate issues as if the app were public.

Claude Security, a beta capability in Claude.ai for Claude Enterprise accounts, accepts context that code can't show. Nadia can describe how the code is deployed, who can reach it, and which risks have been accepted, either as notes or as documents such as architecture docs. This is optional when creating a Project and can be edited later.

Claude stores it in the Project's threat model and uses it to decide what to flag and how to rate it. The threat model and documents are on the Project's Resources tab, and people with the Full role can edit them.